Choosing raw access in the Anthropic C# SDK does not mean giving up the typed `Message`. Code that added `WithRawResponse` to a non-streaming Claude API call, in order to check the status code or headers, can afterward turn the same response into an instance of the C# class whenever it needs one. The method for that conversion is `Deserialize()`.

```csharp
using System;
using Anthropic;
using Anthropic.Models.Messages;

AnthropicClient client = new();

MessageCreateParams request = new()
{
    MaxTokens = 1024,
    Messages = [new UserMessageParam { Content = "Summarize LINQ" }],
    Model = Model.ClaudeOpus5_6,
};

var raw = await client.WithRawResponse.Messages.Create(request);
Console.WriteLine(raw.StatusCode);

Message message = await raw.Deserialize();
```